Ten Compliance API calls made with a valid but under-scoped key normally take ten units from the rate-limit quota, though each ends in 403 Forbidden. The unit is spent first, and the refusal for the missing scope follows. One endpoint reverses that order by verifying the scope ahead of the rate limit, which makes the same mistake cost no quota there: Security posture.